# Worked example: two servers in `managedMcpServers`

An administrator wants everyone who uses Claude Desktop on 3P to have an internal search server and a ticketing server. Both will be managed MCP servers, meaning connectors that the administrator deploys, that show up automatically in each user's connector list, and that users can't remove. Managed servers may be remote (HTTP or SSE) or local (stdio); these two are remote. The organization configures devices through MDM, so the servers go into the `managedMcpServers` key as a JSON array:

```json
[
  {
    "name": "internal-search",
    "transport": "http",
    "url": "https://mcp.example.corp",
    "oauth": true,
    "toolPolicy": { "search": "allow", "delete_document": "blocked" }
  },
  {
    "name": "ticketing",
    "transport": "http",
    "url": "https://tickets.example.corp/mcp",
    "headersHelper": "/opt/corp/bin/corp-sso-token",
    "headersHelperTtlSec": 900
  }
]
```

**Authentication.** When a managed server requires authentication, three methods are available: OAuth sign-in, a headers helper, or a TLS client certificate. The array shows the first two. `internal-search` sets `"oauth": true`. `ticketing` names a headers helper, which is an executable that prints the request headers as a flat JSON object to stdout, and `headersHelperTtlSec` says that those headers stay valid for 900 seconds.

**Helper path.** The value `/opt/corp/bin/corp-sso-token` suits macOS and Linux devices. A Windows device needs its own full path that includes the drive letter.

**Tool rules.** The optional `toolPolicy` object maps a tool name to one of three values: `allow`, `ask`, or `blocked`. In the first entry, `search` is allowed and `delete_document` is blocked. The second entry leaves `toolPolicy` out, which is valid.